"SaaS-card kit" is the name that the frontend-design skill in anthropics/claude-plugins-official gives to one of five traits of AI-generated design. It has four parts: content chopped into identical rounded cards, one border-radius on everything regardless of hierarchy, the same soft grey shadow, `rgba(0,0,0,.1)`, under each card, and gradient washes used as decoration. The skill regards it as legitimate for some briefs but a default rather than a choice.